`bedrock::ClientBuilder::from_env()`, found in `anthropic::platforms::bedrock` in the Anthropic Rust SDK, starts building a Claude client for Amazon Bedrock's `bedrock-runtime` endpoint. It relies on the default AWS credential providers, such as `~/.aws/credentials` or the `AWS_ACCESS_KEY_ID` and `AWS_SECRET_ACCESS_KEY` environment variables.

```rust
use anthropic::{
    platforms::bedrock,
    types::messages::{MessageCreateParams, MessageParam},
};

#[tokio::main]
async fn main() -> anthropic::Result<()> {
    let client = bedrock::ClientBuilder::from_env()
        .region("us-west-2")
        // Required for models numbered 4.6 or lower
        .default_header("anthropic-version", "bedrock-2023-05-31")
        .build()?;

    let params = MessageCreateParams::builder()
        .model("global.anthropic.claude-opus-4-6-v1")
        .max_tokens(256)
        .messages([MessageParam::user("Hello, world")])
        .build();
    let message = client.messages().create(params).await?;
    println!("{}", message.text());
    Ok(())
}
```

Parameters come from `MessageCreateParams::builder()` and go to `client.messages().create(params).await?`.